An international data transfer with no transfer mechanism in place leaves the parties without a lawful transfer mechanism. When both conditions hold in a Data Processing Agreement, meaning a transfer crosses borders and the mechanism is absent, Claude is told to mark the issue 🔴, the red rating in its review memo. That rule is written into the `dpa-review` skill of the privacy-legal plugin, published in Anthropic's claude-for-legal repository.